**`co.uk`, `intranet` and `xn--` in web tool domain lists**

`co.uk` is a registry suffix, and like `gov.uk` or the bare top-level domain `com`, it is rejected in the `allowed_domains` and `blocked_domains` lists of Claude Managed Agents (beta header `managed-agents-2026-04-01`). `intranet` is a single-label name, which is rejected as well. In both cases the `web_search` or `web_fetch` entry needs a full domain such as `example.co.uk`. `xn--` marks the Punycode form, which is how an internationalized domain name must be written, since non-ASCII characters are not accepted.